Reading only the recent part of the Activity Feed leaves older Access Transparency events unexamined. To test those, run verification again on the copies you kept. For anything that is re-read, expect the same log index and identical leaf bytes as when it first verified. A vanished index is a violation, and so is a newly appearing unindexed event during enrollment. Unindexed events from your first run are pre-log history. These rules form the re-check step for the beta transparency log in the Compliance API.